A developer of a PHP event-ticketing site has wrapped her Claude call in a home-made loop that tries again after a brief network drop or a server error. She wonders whether the loop is needed at all.

The Anthropic PHP SDK already has automatic retries. By default it repeats a request up to two times after certain errors, which makes three attempts in total. The failures it retries are:

- connection errors
- timeouts
- 408 Request Timeout
- 409 Conflict
- 429 Too Many Requests
- 5xx server errors

Both cases that her loop targets are on that list, so a plain `$client->messages->create(...)` call handles them with no configuration. Keeping the loop would stack her attempts on top of the SDK's. If she wants a different number of tries, the `maxRetries` request option configures or disables them.